An order-note parser at a restaurant-supply wholesaler is about to go live. It trades Okta tokens for access to the Claude API, and its developer wants a checklist for making sure that only the intended program gets in.

On Claude Platform, that exchange is Workload Identity Federation (WIF), and a federation rule's `match` block determines which Okta tokens qualify. Keep the block as narrow as the use case allows. Four measures tighten it:

1. Put the service app's full Client ID in `subject_prefix`, with no trailing `*`.
2. Match `audience` to the value configured on the Okta authorization server.
3. For finer scoping, add custom claims in Okta's **Claims** tab and check them with the `claims` map or a Common Expression Language (CEL) `condition`.
4. Give every service app its own rule.

The first measure matters because all service apps on one authorization server share an issuer.